A developer maintains a recipe assistant built on the Claude API and keeps hearing that it feels slow. She wants help speeding it up but worries that "faster" will turn into a bigger bill or worse answers. The `/claude-api latency-optimize` workflow fits, because it sets the boundaries before keeping any change. It frames the work around four restrictions: whether cost per task can go up, how much quality can drop, which latency metric matters most, and which percentile of requests to optimize.

She runs `/claude-api latency-optimize` followed by her request. After reporting its first findings, the workflow asks about these restrictions once, as multiple choice, with the first option of each question labeled "(Default)". It leaves out any question that her request already answers or her code settles beyond doubt. A numeric target, or anything off limits, goes in the free-text answer.